**Sent the compaction beta header on my Messages API calls. What else is needed, and at what size does it kick in?**

You also need the edit. Threshold compaction, the beta feature that makes the Claude API summarize older context automatically, is opt-in on the Messages API. Alongside the `compact-2026-01-12` header, add the `compact_20260112` strategy to `context_management.edits`. In the Python SDK, that argument to `client.beta.messages.create` looks like this:

```python
context_management={"edits": [{"type": "compact_20260112"}]}
```

With no trigger specified, compaction begins at 150,000 input tokens. To move that point, add a `trigger` object to the edit, such as `{"type": "input_tokens", "value": 150000}`. The `value` must be at least 50,000, and `input_tokens` is the only supported trigger type.